For Claude's request to carry `Authorization: Bearer YOUR_TOKEN`, a Claude Tag Bundle credential must store the entire text `Bearer YOUR_TOKEN`, scheme and token together, without a leading or trailing space. That text goes in the required, secret `value`, and `Authorization` goes in the required `name`. The pair is one object in a `headers` list, and it replaces any header of the same name. This credential type is `bearer`, managed through the beta Claude Tag API for Claude Enterprise organizations only.